A freelance brand designer holds calls with three clients, and each client prefers a different video service: one sends Google Meet links, another uses Zoom, and the third works in Microsoft Teams. She would like to look up what was said on those calls without leaving the Claude conversation where she drafts her proposals.

Tactiq, a plugin listed in the Claude marketplace, is made for this. It lets users search, read and summarise meeting transcripts and summaries directly from Claude, and it covers meetings from Google Meet, Zoom and Microsoft Teams. Because all three of her clients' platforms are on that list, one plugin reaches every set of calls. To start, she opens the Tactiq listing at claude.com/marketplace/plugins/tactiq and selects "Add to Claude", which opens in a new tab.